Staff at a hair salon can correct what the booking agent remembers about a stylist's schedule through a small web form. The developer wants the save to go through only if nothing changed the note between opening the form and pressing submit.

The agent runs on Claude Managed Agents, and the note is a memory in a memory store (public beta), which holds text files across sessions. In the Python SDK, read the memory when the form opens, then send its hash back as a precondition on save:

```python
mem = client.beta.memory_stores.memories.retrieve(memory_id, memory_store_id=store.id)

client.beta.memory_stores.memories.update(
    mem.id,
    memory_store_id=store.id,
    content="CORRECTED: Dana does not work Tuesdays.",
    precondition={"type": "content_sha256", "content_sha256": mem.content_sha256},
)
```

`mem.content_sha256` comes from the previously read memory. A mismatch returns `409` `memory_precondition_failed_error`, and the form should re-read and retry. The SDK sets the `agent-memory-2026-07-22` beta header.